To get code compiling on netstandard2.0 in Anthropic's C# SDK (anthropics/anthropic-sdk-csharp), a library author plans to write his own copies of a missing attribute and a missing immutable collection. He asks whether they can be public, and whether he should write them at all.

The repository's CLAUDE.md treats the two cases differently. Polyfills are substitute copies of types an older framework lacks. Polyfilled attribute and compiler types stay `internal`, because public copies collide with consumers' own polyfills. His attribute must therefore be `internal`.

Types that ship as netstandard2.0 packages are referenced rather than polyfilled, and the guide names `System.Collections.Immutable` and `System.Threading.Tasks.Extensions`. For the collection, he references the package.